**Elfcare plugin for Claude: four tools, correct?**

Correct. The Elfcare listing in the Claude marketplace shows four tools, which are the named operations that the plugin makes available to Claude:

- `get_image`
- `get_marker_history`
- `get_marker_info`
- `get_results`

All four names begin with `get_`, and the listing describes the plugin's access as read-only. The plugin is for asking Claude questions about your published Elfcare health results, including the doctor summary, biomarkers, imaging results, body composition data and trends over time. Using it means connecting your Elfcare account, and access requires your consent.